**Q: I'm new to administering Claude Desktop. A managed MCP server's OAuth settings show two switches with "Auto-connect" in the name. What's the difference, and is one already active?**

Neither is active; both stay off until an administrator turns them on. Each signs users in to the server without a click, but they rely on different identities:

- **Auto-connect** (`oauth.autoConnect`) signs the user in with their Windows account.
- **Auto-connect with your identity provider** (`oauth.enterpriseManaged`) has the user signed in by the identity provider at which they sign in to Claude Desktop.

The switches appear when the server's **OAuth** menu is set to **Bring your own client**, and they take effect in Claude Desktop 20.10192.0 or later. In an MDM or bootstrap configuration, the keys belong to the server's `managedMcpServers` entry.